**Redaction and preserved-thinking captures**

Redaction cannot be applied to a captured conversation without breaking a preserved-thinking measurement. Preserved thinking is the Claude API check, on models such as Claude Mythos 5.1 and Claude Fable 5.1, that requires the conversation sent back with a `thinking` block to match the one recorded in its `signature`. The check compares the bytes, so masked text no longer represents what was sent. A usable capture is therefore the conversation exactly as the end users had it.